**Q: What did Claude Managed Agents actually do in ARIA, the factory-maintenance hackathon project?**

Claude Managed Agents handled ARIA's agent infrastructure. ARIA (Adaptive Runtime Intelligence), built by Idriss Benguezzou and Adam Hnaien, won the Best Use of Claude Managed Agents prize at Anthropic's Built with Opus 4.7 hackathon. The system continuously watches factory machines: five agents monitor live signals, and an agent that detects a failure or predicts an imminent one produces a work order. The rest of the work was divided differently. Both builders estimate that Claude Code wrote ~80% of the raw lines, while they made domain logic and design decisions by hand. Hnaien named the hosted pieces that Managed Agents supplied as a sandboxed Python environment, secure execution, session persistence and MCP dispatching.